After a cleanup of old settings, a game studio's dialogue-testing pipeline gets `401 authentication_error` when it swaps its identity provider's JWT for an Anthropic token. The developer checks the Claude Console's authentication history, the log of exchange attempts, and sees no entry for the run.

In Workload Identity Federation, each exchange names a federation rule through `federation_rule_id`. A single 401 covers three cases: the ID does not exist, the rule is archived, or the JWT is not authorized for it. They share one error to prevent enumeration.

The missing entry narrows things down. A `401` without a matching history entry usually means that Anthropic did not recognize the `federation_rule_id`. The developer should compare the pipeline's `fdrl_...` ID with the rule ID in the Claude Console and confirm that the rule has not been archived.